"Continue with email" is the Claude login option that works through an emailed link. The user enters their email address in the field on the login screen and clicks the button. Claude then sends a message with the subject line "Secure link to log in to Claude.ai," and that message contains the login link. The option is available on claude.ai, the Claude desktop app and the Claude mobile apps.